**In memory, encrypted, and short-lived**

Memory is the only place the Claude API keeps a conversation that it holds between turns for the `thread` parameter; durable storage never receives it. A server-managed key encrypts the data, and the API deletes it within 1 hour of its last use at the latest. Even so, the feature isn't eligible for zero data retention (ZDR), although an organization's use of other ZDR eligible features continues unchanged. These handling rules apply to message threads, which are in beta.